Every coverage criterion judged satisfied in a prior authorization review needs clinical facts behind it. The rule given to Claude is to record the exact clinical facts supporting each policy criterion, and to withhold the status "MET" whenever specific evidence is missing. Marking a criterion that way without evidence is named as a common mistake in Intake & Assessment, the first subskill of the Prior Authorization Review skill that Anthropic publishes in its anthropics/healthcare GitHub repository.